### Checklist for a valid `project_ids[]` request

**Q:** Terse version, please: what must be true before I send `project_ids[]` to the Compliance API remote session list?

**A:** For `GET /v1/compliance/apps/sessions/remote` in Claude's Compliance API, check these:

1. The request has exactly one `organization_ids[]` value; zero or several fail.
2. It has no `user_ids[]`.
3. Every `project_ids[]` value is a valid project ID.
4. Every project is in the new projects experience, because classic project IDs aren't accepted.

```text
GET /v1/compliance/apps/sessions/remote?organization_ids[]={organization_id}&project_ids[]={project_id}
```

A miss returns a 400 `invalid_request_error` with a message naming the rule, such as `project_ids[] requires exactly one organization_ids[] value.` The call also fails if the named projects together hold more than 5,000 sessions.